Turning on HIPAA for a Claude Enterprise organization and accepting Anthropic's Business Associate Agreement (BAA) is one step. A second, separate step concerns two specific products, Claude Code (local mode) and Cowork (local mode), and it belongs to the Primary Owner. Anthropic's BAA coverage rules call what the Primary Owner applies in that second step "the HIPAA configuration." Enabling HIPAA does not apply it automatically.